**Quick one: best and worst non-English result per Claude model?**

These are zero-shot Global-MMLU scores across the 14 published non-English languages, each given as a percentage of that model's own English score:

| Model | Lowest | Highest |
| --- | --- | --- |
| Claude Fable 5.2 | 98.5% | 99.8% |
| Claude Opus 5.6 | 97.2% | 99.6% |
| Claude Sonnet 5.6 | 95.0% | 99.2% |
| Claude Haiku 5.5 | 87.0% | 98.1% |

Yoruba is the low end for all four models. Spanish is the high end, sharing the top spot with Brazilian Portuguese on Claude Haiku 5.5. Read each row as the spread between languages inside one model, not as a ranking of the models. Differences under about 1 percentage point are within measurement noise.